Which order keeps customers working when traffic moves between workspaces? A music-lesson planner needs the answer before retiring the workspace it set up during prototyping.

In Linked billing (beta, Claude API), requests with a customer's own access token run in the app's default workspace. Move it in this sequence:

1. Make the operator service account, which bills linked customers, a member of the new workspace.
2. In the Claude Console, click **Change workspace** on the app's **Client authentication** tab, select the workspace, and click **Save**.
3. Wait a few minutes; earlier refreshes can return tokens for the old workspace.
4. Refresh the OAuth tokens of every customer who has a refresh token.
5. Have the others approve again with the same scope, without unlinking.
6. Archive the old workspace if it's no longer needed.

Archiving any sooner revokes its customers' OAuth tokens and can't be undone.